A checkbox entry in `fields.json`, as FORMS.md describes it for non-fillable forms in the research-agent PDF skill (anthropics/claude-agent-sdk-demos), has an `entry_bounding_box` that must target the small checkbox square and not the label text. The `label_bounding_box` covers the label, such as "Yes", and an `entry_text` text of "X" checks the box.

```
{
  "page_number": 2,
  "description": "Checkbox that should be checked if the user is over 18",
  "entry_bounding_box": [140, 525, 155, 540],  // Small box over checkbox square
  "field_label": "Yes",
  "label_bounding_box": [100, 525, 132, 540],  // Box containing "Yes" text
  // Use "X" to check a checkbox.
  "entry_text": {
    "text": "X",
  }
}
```